A Spanish practice app should remember which verbs a learner keeps missing, so that next week's chat can drill them. Its developer has been pasting old transcripts into every new request.

The memory tool on the Claude API replaces that habit with files that persist between sessions. Add `{"type": "memory_20250818", "name": "memory"}` to `tools` in a request to a supported model such as `claude-opus-5-6`; no beta header is needed. To save a new file, Claude issues the `create` command, with the location in `path` and the contents in `file_text`:

```json
{
  "command": "create",
  "path": "/memories/weak_verbs.txt",
  "file_text": "Verbs to drill:\n- caber\n- traer\n"
}
```

The tool is client-side, so the app's own handler writes the file to storage it controls. It then confirms in a `tool_result` block, and the recommended string is `File created successfully at: {path}`, here `File created successfully at: /memories/weak_verbs.txt`.